Mateo builds an event ticketing app entirely in JavaScript. He needs to generate new PDF tickets and also edit PDFs that organizers send him, and he would prefer not to bring in a second language to do it.

One library covers both tasks. The pdf skill reference in the research agent of Anthropic's claude-agent-sdk-demos repository describes pdf-lib as a powerful JavaScript library for creating and modifying PDF documents in any JavaScript environment. The reference gives its license as MIT.

Its examples show the two starting points Mateo needs. An existing file's bytes are opened with `PDFDocument.load`, and a blank document begins with `PDFDocument.create`:

```javascript
import { PDFDocument } from 'pdf-lib';
import fs from 'fs';

async function start() {
    const existingPdfBytes = fs.readFileSync('input.pdf');
    const existingDoc = await PDFDocument.load(existingPdfBytes);
    const newDoc = await PDFDocument.create();
}
```